Context engineering has a core tension: the job is not just deciding what to include in a model's context, but also where to put it and what to leave out. The tension exists because every piece of added context pushes other pieces further into the middle of the context window, where large language models are more likely to miss them. When preparing a prompt for Claude, inclusion, position, and omission are all part of the decision.